Vision, as a capability in Apple's Foundation Models framework, is available with Claude through Claude for Foundation Models, a Swift package in beta for the OS 27 releases. A model declares it when image input is among the model's capabilities, the list of what a `ClaudeModel` accepts. The app supplies image content with the framework's standard session API. The package then converts that content to the image format of the Claude API.